An on-call engineer at a furniture retailer finds that her gateway rejects every token from Claude as expired or not yet valid. The gateway runs on an old virtual machine, and its clock has drifted by several minutes.

Tokens from Claude Tag's federated agent access have a short, fixed window. Each one expires 10 minutes after it is issued, which is recorded in the `exp` claim. It becomes valid 15 seconds before issue, which is recorded in the `nbf` claim. A gateway should check `exp` and allow up to 60 seconds of clock skew.

A drift of several minutes is well past that allowance, so the engineer's first job is to correct the machine's clock. She then confirms that the verifier checks `exp` with a skew tolerance of no more than 60 seconds.